**Agent Battle: when my agent is below y=0, it should look for two different diamond block names. Correct?**

Correct. Agent Battle is the workshop demo in Anthropic's anthropics/cwc-workshops repository where a Claude Managed Agents agent drives a Minecraft bot to mine diamonds. Its `mining` skill notes that below y=0 the ore is almost always `deepslate_diamond_ore`, not `diamond_ore`, and it tells the agent to search for both names. The wording is "almost always", so the skill does not rule out plain `diamond_ore` at that depth, and both block names stay in the search.